**Q: My MCP server lowers the temperature on sampling requests, but some clients seem to pay no attention. Which tuning knobs can I actually count on?**

Only `maxTokens` binds the client. Model Context Protocol (MCP) Sampling offers three further parameters:

- `temperature`: higher values give more randomness, lower values give more stable output, and the valid range depends on the model provider.
- `stopSequences`: an array of sequences that stop generation.
- `metadata`: additional provider-specific parameters.

A client MAY modify or ignore all three. One reason is that its model may not support a given parameter, leaving the client unable to use it. Sampling is deprecated as of protocol version `2026-07-28`, and existing implementations SHOULD migrate to integrating directly with LLM provider APIs.